`bedrock::ClientBuilder::from_env()` starts the construction of an Amazon Bedrock client in Anthropic's Rust SDK. Chaining `.auth(bedrock::Auth::ApiKey(...))` makes the client authenticate to the `bedrock-runtime` endpoint with a bearer token, a substitute for AWS credentials, and `.region(...)` selects the AWS region before `.build()?` finishes the client. Claude models numbered 4.6 or lower need one more call on the builder, the `default_header` line below.

```rust
let client = bedrock::ClientBuilder::from_env()
    .auth(bedrock::Auth::ApiKey("your-bearer-token".into()))
    .region("us-west-2")
    // Required for models numbered 4.6 or lower
    .default_header("anthropic-version", "bedrock-2023-05-31")
    .build()?;
```